Dmitri runs the cloud setup for a small logistics firm. His servers and networks are described in configuration files, and he wants a tool that works through those files on its own while staying hosted on his side. Browsing the Claude marketplace, he finds Turf, listed as a plugin at claude.com/marketplace/plugins/turf.

The listing describes Turf as a self-hosted, autonomous infrastructure-as-code tool, meaning one that manages infrastructure from configuration files. It is built on OpenTofu. Both traits match what Dmitri asked for: self-hosted covers where it lives, and autonomous covers how it works. The page has an "Add to Claude" link, which opens in a new tab, and notes that the included Turf component runs on the user's computer.